**Q: Quick table, please: what does each `evaluated_permission` value require from my client in a Claude Managed Agents session with async tools?**

In a session created with `async_tools={"type": "enabled"}`, where the agent keeps working while calls run, read the field as soon as the event arrives:

| Value | Event | Client action |
|---|---|---|
| `allow` | `agent.custom_tool_use` | Start the tool |
| `deny` | `agent.custom_tool_use` | Don't run the call |
| `ask` | Any tool-use event | Allow or deny the call |

`ask` is the broad case: it can appear on any tool-use event, not only on calls to custom tools (the tools that your own code runs). You answer it with a `user.tool_confirmation` event. If the call that you allowed is a custom tool, start it when the server echoes your confirmation.